**Certified queries in Claude Data**

Certified queries are a beta feature of Claude Data, the Anthropic product formerly named Claude Dashboards. They let a company's data team create certified definitions of metrics by certifying the queries everyone should use. The aim is that teams don't end up building or working on dashboards with conflicting data. Charts built on these metrics carry a "certified" badge.